Server certificate expiry applies to a Claude Enterprise MCP tunnel marked "This is a beta tunnel": the certificate expires after 90 days. The tunnel can't be upgraded in place and has to be kept working until a new tunnel replaces it. In the meantime, check that renewal runs for the old install, whether it's deployed with Helm or with Docker Compose.